# Background work and subagents in Claude Code 2.1.359

A Claude Code session often has work running beside the main conversation: shell commands in the background, background agents, and subagents that handle part of a task. Version 2.1.359 (January 5, 2027) changed several rules about this work.

The first concerns hooks. When a user's message moved a command to the background, `PostToolUse` hooks, which follow a tool call, were changed to run before the command finished, with no output. The change covered Bedrock, Vertex and Foundry, along with sessions that have telemetry off. Setting `CLAUDE_CODE_DISABLE_BACKGROUND_TASKS=1` avoids the case by keeping commands in place.

Stopping also became more selective. In a user's own cloud sessions on Claude Code on the web, Stop was changed to end only the reply in progress. Background agents carried on, and the user could stop them separately.

Cleanup gained a trust condition. A `-p` session began leaving old subagent worktrees, which are separate git working copies, in any untrusted repository that it reached with `cd` or opened without `project` or `local` in `--setting-sources`. An owner who trusts the repository restores the cleanup.

Subagents also received their tools differently. Whether one got the task-tracking tools came to depend on its own model and not on the session's. When a subagent used the organization's MCP server in place of its own, a `tools` list that named some of that server's tools restricted it to those.